**Q: I found SEP-932 on MCP governance and it's marked "Final". Does that mean it's the up-to-date rulebook?**

No. For this Model Context Protocol (MCP) proposal, Final status means the text is preserved as a historical record of the design as it was accepted. Changes made to the protocol after finalization are not reflected in it. For authoritative requirements, go to the current MCP specification and its changelog.

SEP-932, titled "Model Context Protocol Governance", is a Specification Enhancement Proposal (SEP) of the Process type. David Soria Parra authored it, and it was created on 2025-07-08. It had no sponsor, and its pull request is #931, one number below the SEP's own. Read it to learn what was agreed at the time.